To understand relevant existing code at both high and low levels, Claude is instructed to split the investigation among 2-3 agents running at the same time, each aimed at its own aspect: one might look at similar features, another at architecture, another at user experience or a high-level view. All of them trace the code comprehensively for abstractions, architecture and control flow. These are code-explorer agents, launched in parallel during Phase 2 (Codebase Exploration) of the Feature Development Plugin's `/feature-dev` command in anthropics/claude-plugins-official.